# Running the MCP Inspector CLI in CI with no login prompts

A CI pipeline needs a command that either works with a token already saved or stops at once. The MCP Inspector CLI can be told explicitly to behave that way: it takes a token from the shared store when one exists and fails straight away when none does. No browser window opens, and neither an interactive OAuth login nor a step-up request for extra scopes begins. The example below lists an HTTP server's tools in this mode, which the `--stored-auth-only` flag selects.

```bash
mcp-inspector --cli "$URL" --transport http --stored-auth-only --method tools/list
```